Each `user.tool_confirmation` in Claude Managed Agents covers a single tool-use event. If several calls are pending, the client responds once for every event that has `evaluated_permission === 'ask'`, using that event's `id`. In this TypeScript sketch (beta API), `pending` holds those events and `approve()` is the developer's own decision function:

```ts
for (const event of pending) {
  await client.beta.sessions.events.send(session.id, {
    events: [{
      type: 'user.tool_confirmation',
      tool_use_id: event.id,
      result: (await approve(event)) ? 'allow' : 'deny',
    }],
  })
}
```